**Pinning a verified tunnel chart when Argo CD is older than 3.1**

Copying the verified chart to a registry that you control, one with immutable tags, and setting its exact version is how versions of Argo CD before 3.1 take a new Claude Enterprise MCP tunnel release. From 3.1 onward, the chart's digest goes in `targetRevision` instead. Either way, wait for the upgrade's checks to pass before setting the chart. These edits, like ordinary value changes, are made in the Argo CD Application, followed by a manual sync and a watch on the rollout.